**Watching Claude Desktop's MCP logs as they are written**

Whether you can follow new log lines from Claude Desktop's Model Context Protocol (MCP) logging with the commands below depends on the platform. On Windows, you see only recent logs, using this PowerShell command:

```powershell
type "$env:AppData\Claude\logs\mcp*.log"
```

On Linux and macOS, one command shows the recent logs and keeps following new ones. That command is `tail`, shown first for Linux and then for macOS:

```bash
tail -n 20 -f ~/.config/Claude/logs/mcp*.log
```

```bash
tail -n 20 -f ~/Library/Logs/Claude/mcp*.log
```